When reading the network requirements for an MCP tunnel on Claude Platform, now in research preview, you will meet an egress range for traffic from cloudflared out to the tunnel edge. That range belongs to a different hop from the one where the proxy decides which MCP server addresses it may dial. The proxy-to-upstream connection has its own rule, an RFC1918-only default adjustable through `upstream.allowed_ips`, and that rule is the proxy's upstream IP validation.